An hour before a review, Grace worries that one stalled background lookup will leave her with half a document.

The pre-meeting skill of Anthropic's Claude for Financial Advisors plugin tells Claude to finish every read within the turn. Reads normally go to subagents. If a dispatch errors, is refused because the concurrent-subagent limit is reached, returns `CANNOT CALL`, or hasn't come back when the turn would otherwise end, Claude does that read inline, with the same system, tools, schema and window. The result goes in exactly as a returned block would. The research-platform read is the exception and has its own rules.

In the skill's words, "a slower prep doc is the fallback, a half-built one never is." An `IDENTITY MISMATCH` does not count as outstanding, since it is a question for the advisor. None of these failures is fixed by dispatching the same read again.